The setup screen of a catering company's event-planning tool lets an administrator pick how to reach Claude, and two of the options carry the Bedrock name. Amara, who maintains the tool, greyed out "show the menu line behind each answer" for Amazon Bedrock (bedrock-runtime) because she had confirmed support only for Amazon Bedrock.

The option she disabled depends on citations, the Claude Platform feature that returns the exact passages of a supplied document that support each claim. Amazon Bedrock and Amazon Bedrock (bedrock-runtime) are listed as two separate platforms, and both support citations. For each one, the Messages API has the status Available for all models.

Amara turns the option on for both choices. In either case the tool sends the menu as a `document` block with `citations` enabled, then displays the `cited_text` of each entry in a text block's `citations` list.